**`events/list` and `events/poll`**

`events/list` returns every event type of a Model Context Protocol server, across all pages, and needs no companion flags in the MCP Inspector CLI client. `events/poll` performs one poll of one event type. It requires `--event-name` and optionally takes `--event-arg` and `--cursor`. The `<name>` below stands for the event type's name.

```bash
mcp-inspector --cli node build/index.js --method events/list
mcp-inspector --cli node build/index.js --method events/poll --event-name <name>
```